Gareth is planning a Claude Desktop rollout at a law office where everyone uses the same credential helper command. He has heard that keys naming local commands trigger an approval dialog, and he wonders whether putting `inferenceCredentialHelper` in his MDM profile will prompt sixty people on Monday.

It will not. Claude Desktop asks for consent only for values that a bootstrap response delivers, meaning the JSON returned by a bootstrap server, an HTTPS endpoint an organization hosts to supply per-user configuration. The same keys delivered through device management apply without prompting.

Gareth can therefore place the key in the profile and deploy with MDM, which is the simpler route when one configuration covers the fleet. One caution applies if he adds a bootstrap server later: once a bootstrap response is available, the app does not consult MDM for any key the server is permitted to set.